**Troubleshooting: first Claude Managed Agents session in the Java SDK**

**`BetaManagedAgentsAgentParams` does not resolve.** Check the import. The class describes the agent reference that a session holds, and it sits in `com.anthropic.models.beta.sessions`. Importing it from the `agents` package is wrong. The class that enables async tools at session creation, `BetaManagedAgentsSessionAsyncToolsEnabledParams`, comes from the same `sessions` package:

```java
import com.anthropic.models.beta.sessions.BetaManagedAgentsAgentParams;
import com.anthropic.models.beta.sessions.BetaManagedAgentsSessionAsyncToolsEnabledParams;
import com.anthropic.models.beta.sessions.SessionCreateParams;

var params = SessionCreateParams.builder()
    .agent(BetaManagedAgentsAgentParams.builder()
        .id(agent.id())
        .version(agent.version())
        .build())
    .environmentId(environment.id())
    .asyncTools(BetaManagedAgentsSessionAsyncToolsEnabledParams.builder().build())
    .build();
```

Here `agent` and `environment` were created beforehand, and the reference carries the agent's ID together with its version.

**The `auto` permission policy cannot be used.** Look at the version of `com.anthropic:anthropic-java` in your build. The policy, set with `BetaManagedAgentsAutoPolicy`, has a minimum SDK version of 2.63.0. Upgrade if yours is older.

**A session appears to be waiting.** If the agent uses `auto`, one of its tool calls may have paused for approval. That is expected under this policy. Your event loop, the code that streams the session's events, is responsible for replying. For a run with no one watching, the reply should be `deny`.

**You cannot find the session's trace.** The address is `https://platform.claude.com/workspaces/default/agents/sessions/` with the session ID appended. The `default` segment applies to API keys in the Default workspace. For a key in any other workspace, substitute that workspace's ID.